**So our model gateway collects the full response from the model and only then returns it. Short answers come through fine. Is that setup OK to keep in front of a self-hosted Managed Agents server?**

Change it. A gateway that handles model calls from a self-hosted Claude Managed Agents server has to pass on streamed replies as they arrive. If it holds them back, long replies can fail, so success with short answers doesn't show that the setup is safe.

Configure the gateway to relay the stream as it comes in, and do so before you restart your servers to start sending model calls through it.